A deny rule on `unreadable`, the `sensitivity_labels.type` answer for files that can hold a Microsoft Purview label Anthropic couldn't read, is not a block on all encrypted files. In the beta file checks of Inference hooks for Claude Enterprise, two encrypted cases normally give other answers to the AI security server. A PDF file that opens with no password normally gives `found`, and an encrypted ZIP file normally gives `not_applicable`. Neither is caught by that rule.